A history lecturer has ten minutes before class and a rough idea: she wants to find out what her students already believe about the causes of a war, then test them on the week's reading. Building slides by hand would take longer than she has.

With Menti, the plugin by Mentimeter that can be added to Claude, she does not design the slides herself. She describes what she wants to ask her audience, and Menti creates the matching interactive slides. Mentimeter's listing says an idea for an upcoming meeting can be turned into a Menti "in seconds," and it names town halls, workshops, lectures and classes as settings where this works. For the lecturer, the input is a plain description of her two questions, and the output is interactive slides for her students.